**Error handling that misses unsupported models on Bedrock**

An error handler that looks for the words "per-turn effort" to detect an unsupported model won't catch the case on Amazon Bedrock. There, a mid-conversation effort change sent to Claude Fable 5, to any other model lacking support, or to Claude Opus 5 fails with a 400 that reads `Extra inputs are not permitted`. The longer text, `output_config.effort requires a model that supports per-turn effort; this model does not`, is not what Bedrock sends. The feature involved is per-message effort, currently in beta.